Before a Claude Code session reports done, a helper can check that the change works: launch the app with `make run`, try the changed behavior plus the two closest neighboring flows, and describe what it ran, what it saw and whatever differs from plan.md, while repairing nothing. An example subagent does this with only the `Bash` and `Read` tools:

```markdown
---
name: verifier
description: Runs the app and checks the change works before the session reports done
tools: Bash, Read
---
Start the app with make run. Exercise the changed behavior and the two
nearest neighboring flows. Report what you ran, what you saw, and any
behavior that does not match plan.md. Do not fix anything; report only.
```

The definition is saved as `.claude/agents/verifier.md`.